`plugin.register` is the event that a Claude Code policy mod receives each time another mod is about to load. A policy mod is an organization's own mod, and when it is listed in the `prependPlugins` setting it can refuse the loading mod. The hook on this event fails open. If it throws, or if it exceeds its time limit, Claude Code skips the hook, and the mod that was being checked loads as though the check had not run.